**A 400 error after requesting `json_object` or `text` from Claude**

When OpenAI SDK code pointed at the Claude API fails with a 400 error and the request asks for `json_object` or `text` output, the output format setting explains the failure. Anthropic's OpenAI SDK compatibility layer refuses both values instead of ignoring them. A developer who wants JSON from Claude through the layer supplies a schema: the one thing `response_format` takes there is `json_schema` combined with `strict: true`.